Noor's team reaches Claude through Google Cloud, and she needs the address for fetching the cases that Anthropic has sent about flagged messages. The List Review Cases endpoint, from the beta Claude API reference, has a longer URL on Google Cloud (Anthropic managed). The host is `claude.googleapis.com`. The path names her project, uses the location `global`, passes through `claudeOrganization/invoke`, and ends with the usual `/v1/compliance/review/cases`:

```bash
curl https://claude.googleapis.com/v1/projects/$ANTHROPIC_GOOGLE_CLOUD_PROJECT/locations/global/claudeOrganization/invoke/v1/compliance/review/cases \
    -H 'anthropic-version: 2026-10-21' \
    -H "Authorization: Bearer $(gcloud auth application-default print-access-token)"
```

The one variable in the address is `ANTHROPIC_GOOGLE_CLOUD_PROJECT`, which she sets before running the command. The segment `v1` appears twice, once right after the host and once after `invoke`.